`accessor_department` is a string on an `anthropic_access` activity, the Access Transparency event in the Compliance API Activity Feed, and it names the Anthropic team that performed the access. The enum `reason_code` beside it states why the access happened. The `actor` object never varies, since the identity of the individual employee is not disclosed. An excerpt shows all three, with `Safeguards` and `safety_review` as example values:

```json
{
  "actor": { "type": "anthropic_actor", "email_address": null },
  "accessor_department": "Safeguards",
  "reason_code": "safety_review"
}
```